**How should I divide my eval cases when iterating on my Claude app's score?**

Use a train/test split as the default. When you hill-climb a Claude-powered app (run a fixed eval, read failures, change something, rerun), an analyzer reads transcripts each round to propose changes. *Train* is the set whose transcripts the analyzer reads. *Test* is everything else. You score test every round alongside train, but the analyzer never opens its transcripts. The test score picks the winning round and is the headline number you report. The reason is that the analyzer will, by design, fix the specific cases it sees, so the reported score has to come from cases it never read.